**Q: New to this, sorry. I'm told I need an "org admin token" to fetch a service account from the Claude API. Where does that come from?**

There are two places to get it. The first is the `ant` login command, run with the scope specified:

```bash
ant auth login --scope org:admin
```

The second is a workload identity federation (WIF) rule. Either route can supply what the Get Service Account endpoint demands, which is an OAuth access token with the `org:admin` scope. That endpoint, `GET /v1/organizations/service_accounts/{service_account_id}`, is one of the beta organization endpoints and returns one service account, a named non-human identity in your organization. An Admin API key is not a third option, since the endpoint does not accept one.